`/bundles/{bundle_id}/credentials` and `/bundles/{bundle_id}/domains` share one pattern in the Claude Tag API, which is in beta for organizations on a Claude Enterprise plan. On either path, `GET` lists the bundle's items and `POST` adds one. With `/{id}` appended, `GET` reads, `POST` updates and `DELETE` deletes a single item. Deleting a credential also deletes its secret, which can't be undone. Some credential types, such as OAuth sign-ins, can be listed here but are added, changed and deleted in claude.ai.